Request size limits on the Claude API are separate from the token limit of the context window, and a request carrying many images or large documents might hit them first. There is also a cap on count. One request can include up to 600 images or PDF pages, and that number drops to 100 on models with a 200k-token context window. Staying under the token limit does not by itself mean that a large request will fit.